`thinking.block_binding` (a request field) and `anthropic-beta` (a header) have to pass through any proxy that filters requests from self-hosted Claude Managed Agents to the Claude API. The requirement applies to upgrades from 0.16.0 or earlier, and model calls from the new release can fail if the proxy blocks them. Where the proxy can't be changed to allow the two, the alternative is to turn off earlier thinking.